**Is it always two calls to start a Managed Agents session?**

*I thought I had to create the session, then send the prompt separately.*

One request can do both. In the Python SDK, pass `initial_events` to `client.beta.sessions.create`. This example assumes `ANTHROPIC_BASE_URL` and `ANTHROPIC_API_KEY` point at a self-hosted Claude Managed Agents server:

```python
import os

from anthropic import Anthropic

client = Anthropic()

session = client.beta.sessions.create(
    agent=os.environ["AGENT_ID"],
    environment_id=os.environ["ENVIRONMENT_ID"],
    initial_events=[
        {
            "type": "user.message",
            "content": [
                {"type": "text", "text": "List the files in the working directory."}
            ],
        },
    ],
)
print(session.id)
```

`AGENT_ID` and `ENVIRONMENT_ID` are shell variables holding your agent's and environment's IDs. The printed session ID begins with `sesn_`, and the agent begins working immediately.